**`new Set([...KEYBOARD, ...CLICKS])`**

`new Set([...KEYBOARD, ...CLICKS])` merges two arrays of tool names into one ask-first set for the beta computer toolset in Claude's TypeScript SDK. An ask-first set lists the tools for which your `confirm` approval function prompts a person. Using the merged set means that clicks need a human yes, just as keyboard input does. Tools outside it are still approved without a prompt.

```typescript
const KEYBOARD = ["type", "key", "hold_key"];
const CLICKS = [
  "left_click", "right_click", "middle_click", "double_click",
  "triple_click", "left_click_drag", "left_mouse_down", "left_mouse_up"
];
const ASK_FIRST = new Set([...KEYBOARD, ...CLICKS]);
```

The Python SDK counterpart, with sets, is `KEYBOARD | CLICKS`.